New customers keep telling Omar, who owns a pet grooming salon, that they nearly booked elsewhere because his shop never came up when they searched online or asked a chatbot for a recommendation. He hasn't connected any business tools to Claude yet.

The `seo-ai-visibility` skill in the Claude Small Business plugin suits this problem. A skill is a set of instructions for one task, and this one checks how easily customers can find a business on search engines and AI assistants, then gives the fixes. It requires no connectors, so Omar can run it right away. Shopify and Wix are optional connections.

With the plugin added on a Pro, Max, Ultra, Team or Enterprise plan, he types `/` in the chat bar and picks the skill, or describes the problem in plain English.